After every deep review of his mobile app's code, Tomás copies each reported bug into a new prompt and asks for a fix. He would like the review and the repairs to come from a single command.

In Claude Code, the `--fix` flag combines with ultrareview, the deeper cloud version of `/code-review`:

```text
/code-review ultra --fix
```

The review runs in the cloud first. When the findings arrive back in his session, Claude Code asks Claude to apply them to his working tree. The edits go through his permission mode, so he may be asked to approve them.

Tomás needs to be authenticated with a claude.ai account, among other requirements. On Amazon Bedrock, Google Cloud's Agent Platform or Microsoft Foundry, ultrareview isn't available and a local review runs in his session.